Multi-issue tickets are support interactions in which a customer brings up more than one problem at once. Claude might have difficulty telling which problem is the primary concern, which makes these tickets a known edge case for routers built on models such as `claude-haiku-5-5`. The solution is to clarify the prioritization of intents. With that ordering made clear, Claude can better rank the intents it extracts from the message and identify the main one.